**Our app was renamed, and I expected to send the change for review from the Claude Console like everyone else. A teammate says that's impossible because of where our default workspace is located. True?**

Your teammate is right if your organization's default workspace is in the EU. In that case, the Claude Console can't send a Sign in with Claude OAuth app for review, and it can't send a change to the app for review either. Contact [Anthropic support](https://support.claude.com/en/articles/9015913-how-to-get-support) instead.

Switching to another workspace doesn't get around this, because the Console sends reviews only from the organization's default workspace. Sign in with Claude is a Beta Service, and its behavior can change during the beta.